A chat application built on the Claude API runs turn after turn until its token threshold is reached, then stops to generate one summary of the conversation while the user waits. Only after that summary arrives does the chat go on. The wait at the context limit is what makes the pattern slow. The Claude Cookbook recipe "Session memory compaction", written for the Anthropic Python SDK, names this pattern traditional compaction.